**My Claude Science session died halfway through a clinical-trial-forecast run. Could a simulation still be going, and how do I kill it?**

It could. The workflow of the clinical-trial-forecast skill, from Anthropic's anthropics/life-sciences repository, stops its background simulation jobs when it finishes. A session that ends early is the exception, because a job can then keep running. Look for it with:

```
ps axww | grep "bg.py _run"
```

Take the job's process ID from that listing and substitute it for `PID` in this command:

```
kill -- -PID
```

Keep the minus sign in front of the process ID, as shown. This command stops the job and also stops the simulation that the job started.